**Creation order: lead first or specialists first? Claude Managed Agents, Python SDK.**

Specialists first. The lead's `multiagent_20261001` config lists its roster (the agents it may delegate to) in `predefined_agents`, and a specialist appears there as the plain ID returned by `client.beta.agents.create`. That ID has to exist before you can create the lead. The same list also accepts the object `{"type": "self"}`, which lets the lead spawn a copy of itself, so IDs and that object sit side by side.

```python
reviewer = client.beta.agents.create(name="Concurrency reviewer", model="claude-sonnet-5-6")
test_writer = client.beta.agents.create(name="Test writer", model="claude-sonnet-5-6")
lead = client.beta.agents.create(
    name="Engineering lead",
    model="claude-opus-5-6",
    multiagent={"type": "multiagent_20261001",
                "subagents": {"type": "enabled",
                              "predefined_agents": [reviewer.id, test_writer.id, {"type": "self"}],
                              "inline_agents": {"type": "disabled"}}},
)
```

The snippet omits prompts, tools and the `workflows` block for brevity. Managed Agents is in beta, and the SDK sets the `managed-agents-2026-04-01` header on these calls automatically.